The Asana plugin, available in Anthropic's plugin marketplace, is the companion to the Asana connector in Claude Tag. The connector supplies Claude's credential for Asana's HTTP API, and the plugin is what lets Claude know how to call that API. An admin connecting Asana to Claude Tag should set up both, either by keeping the plugin box selected in the connect form when it is offered or through the Skills and plugins tab.